**I'm writing test fixtures for interrupted strict tool calls in streaming. Which stream endings do I need to simulate?**

Cover three endings. When a call to a `strict: true` tool ends unfinished in a Claude API stream, the stream closes in one of these ways:

1. With `stop_reason: "schema_enforcement_failed"`.
2. With an early stop, such as `max_tokens`.
3. With an `error` event.

In each fixture, make the last `tool_use` block an open one: partial input, no `content_block_stop` event, and no block after it. Then assert two behaviors in your client. It runs none of the response's tool calls, including those in closed blocks, and it leaves the open block out of the next request. Treat `max_tokens` as one example of an early stop, so the handler shouldn't match on that value alone.